**Q: Our MCP client sees the server's name and version in each response. We planned to allowlist trusted servers by that name. Good idea?**

No. In Model Context Protocol (MCP) 2026-07-28, that information comes from the `"io.modelcontextprotocol/serverInfo"` key in a result's `_meta`. It identifies the server software producing the response with an `Implementation` object, in which `name` and `version` are required and other fields are optional.

```json
{
  "_meta": {
    "io.modelcontextprotocol/serverInfo": {
      "name": "ExampleServer",
      "version": "1.0.0"
    }
  },
  "resultType": "complete"
}
```

The server reports this value itself, and the protocol does not verify it. It is intended for display, logging and debugging. Clients SHOULD NOT rely on it for security decisions, which covers your allowlist, and SHOULD NOT use it to change their behavior. It may also be missing: servers SHOULD include it on every response unless specifically configured not to.